**Q: I have dozens of projects in Claude Code. Do I really have to run the purge once per folder?**

No. Pass `--all` instead of a path, and `claude purge` clears Claude Code's state for every project at once:

```bash
claude purge --all
```

Prompt history is treated differently in this mode. When you purge a single project, the command filters `~/.claude/history.jsonl`, removing only the lines for prompts typed in that project. With `--all`, it deletes `history.jsonl` outright. That file supplies up-arrow prompt recall, `Ctrl+R` history search, and `!` shell-command completion, so you lose what it held for all projects.